Tool calls executed on the server, such as `web_search` or `advisor`, used to vanish without notice in the Claude Agent SDK for Python, and so did their results. Version 0.1.65 ended that silent dropping by giving the content its own block types, which applications could then see and handle. The two new types were named `ServerToolUseBlock` and `AdvisorToolResultBlock`.

```python
def server_calls(blocks):
    return [b for b in blocks if isinstance(b, ServerToolUseBlock)]
```